**Q: Our training app splits a Zoom class into small groups. How would I set up and run breakout rooms from code?**

With the Zoom Meeting SDK Web Client View, you create them by passing `ZoomMtg.createBreakoutRoom` a `rooms` array of objects, each with a `name`. The Zoom plugin for Claude lists the rest: `openBreakoutRooms({})` and `closeBreakoutRooms({})` open and close the rooms, `joinBreakoutRoom({ roomId })` and `leaveBreakoutRoom({})` enter and exit one, `moveUserToBreakoutRoom` moves a user to a given `roomId`, and `getBreakoutRoomStatus` reports status through a `success` callback.

```javascript
ZoomMtg.createBreakoutRoom({
  rooms: [{ name: 'Room 1' }, { name: 'Room 2' }]
});
ZoomMtg.openBreakoutRooms({});
ZoomMtg.joinBreakoutRoom({ roomId });
ZoomMtg.getBreakoutRoomStatus({
  success: (res) => console.log(res)
});
```